**Worked example: sorting Vaisala Xweather tool names into groups**

The Vaisala Xweather plugin, a weather plugin in the Claude marketplace, has 21 listed tools. All 21 names start with `xweather_get_`, so the prefix cannot tell them apart, and sorting depends on the words that follow it. This exercise sorts four of the plugin's groups and counts the distinct tools in them.

**Step 1: current conditions.** Four tools go here: `xweather_get_current_weather`, `xweather_get_current_weather_impacts`, `xweather_get_current_active_weather_alerts` and `xweather_get_current_airquality`. The running total is 4.

**Step 2: historical data.** Three names contain `historical`: `xweather_get_historical_hail`, `xweather_get_historical_lightning_strikes` and `xweather_get_historical_tropical_cyclones`. The total rises to 7.

**Step 3: tropical weather.** This group has four members, namely `xweather_get_current_active_tropical_systems`, `xweather_get_current_tropical_storms_near_location`, `xweather_get_tropical_cyclone_detail` and `xweather_get_historical_tropical_cyclones`. The last of these was already counted in step 2, because it is both historical and tropical. Only three are new, which makes 10.

**Step 4: conditions and summaries.** Four more tools belong together: `xweather_get_weather_conditions`, `xweather_get_aggregated_weather_conditions`, `xweather_get_daily_weather_summaries` and `xweather_get_aggregated_daily_weather_summaries`. The total reaches 14.

These four groups account for 14 distinct tools, and the plugin's other seven tools fall outside them.